A staff engineer has to move a large codebase off an old framework. He has been splitting the migration into dozens of small Claude Code sessions and tracking progress in a spreadsheet, and he would like one run that carries the job to the end.

Dynamic workflows in Claude Code fit this. They let Claude run large engineering tasks, such as migrations, audits and codebase-wide bug hunts, from start to finish in a single session. On Claude Enterprise plans, the Claude Code dynamic workflows capability in custom roles gives access to them. His administrator can grant it in a custom role under Organization settings > Roles, provided the feature is enabled at the organization level and his role is "Custom."

Both of them should weigh the size of these runs: they can last for hours and use more tokens than a typical session.